**Logging in from a shell works, but Claude Desktop won't connect**

Priya, a data engineer, reaches her analytics server with `ssh` every morning. When she starts an SSH session in Claude Desktop, which runs Claude Code on that remote machine, the connection fails.

A working terminal login doesn't guarantee the same result in Desktop. Five SSH setups can succeed in a terminal and still fail or act differently in Claude Desktop:

1. `ProxyJump`, SSH certificates, or Kerberos, on Windows
2. A `ProxyCommand` that needs shell variables or AWS credentials, on macOS or Linux
3. A `RemoteCommand` that enters a container
4. Port forwarding
5. A macOS remote machine that connects to other devices on its local network

Priya should compare her setup with this list and follow the fix for whichever item matches. If she uses none of the five, her next step is to get Claude Desktop's logs.